**Where an S3 skills folder can be mounted in a Bedrock sandbox**

An S3 folder of skills for a Claude Managed Agents agent on Amazon Bedrock must be mounted somewhere under `/mnt/`, but not at or below `/mnt/workspace` or `/mnt/memory`. The location uses only letters, digits, `.`, `_`, `-` and `/`. It cannot end in `/` or contain an empty, "." or ".." segment. Each segment holds up to 255 characters, and the whole path up to 1024. In the beta `POST /anthropic/v1/agents` body, the value goes in `mount_path` of an `s3_mount` entry:

```json
{"mount_path": "/mnt/team/skills_v2"}
```